Hoping to practice conversation before moving abroad, Jonas changed the Claude app's menus to his new country's language. The buttons switched, yet Claude's spoken replies stayed the same as before.

That result is expected. The app's display language and the language of voice mode, Claude's beta feature for spoken conversations, are separate, and altering the first leaves the second untouched. Jonas needs to open Settings > General, find Voice > Language and choose the language there. He can also ask Claude to switch languages in the middle of a voice conversation. Voice mode supports many languages on all plans and on Claude Mobile, Claude Desktop and the web, with support for languages other than English in beta.